# Drawing the inbound arrows for self-hosted Claude Managed Agents

An architecture drawing of self-hosted Claude Managed Agents has a server box that you operate. Each arrow below points from the party that opens the connection to the party that accepts it.

**Applications to the server.** These are API requests. They arrive at `127.0.0.1:8400` unless you change `server.addr`, the setting that controls both address and port. With the default in place, the caller has to be on the same machine as the server.

**Workers to the server.** A worker is a program that picks up work and runs the agent's shell and file tools in a sandbox. The arrow has one head, because the server never dials a worker. Label it with the token that the server generates and passes along with each piece of work.

**Egress gateway to the server.** Draw this one only if you run the gateway, an optional proxy between sandboxes and the internet, and have enabled its listener. The default is port 8410 on all interfaces, and the gateway presents its key. Mark the arrow as sensitive: it is unencrypted HTTP, and responses carry stored credential values. The Compose stack and the server Helm chart admit only the gateway there, and any other way of running the server needs the same restriction from you.

**Anthropic to the server.** Leave this arrow out. Anthropic cannot remotely reach the server or read its log.

A legend of credentials needs three origins: those you set or created, those your identity provider issued, and those the server generated. Anthropic is not a fourth origin, as it issues none of these credentials and holds none of them.